A language-learning app's backend team wants Claude to use any HTTP method on its lesson-authoring service, and the draft request spells out a long list of methods and paths. There is a direct way to say "all" in the Claude Tag API, which is in beta and available only to Claude Enterprise organizations. In a domain entry, a Bundle's allow or block rule, `null` for `methods` matches every method and `null` for `path_patterns` matches every path.

```json
{
  "match": {
    "hosts": ["authoring.example.com"],
    "ports": [443],
    "methods": null,
    "path_patterns": null
  },
  "action": {"type": "allow"}
}
```

Ports follow a stricter rule. On an allow entry, `ports` must be a list, as shown above. Setting `ports` to `null` is for block entries, where it makes the entry match every port.